**Q: A customer cancelled, and I want to retire the vault holding their MCP credentials. My call `client.Beta.Vaults.Archive(ctx, vault.ID)` won't build. What's missing?**

The third argument is missing. In the Go SDK for Claude Managed Agents, archiving a vault takes the context, the vault ID and a params struct, which is passed empty:

```go
_, err = client.Beta.Vaults.Archive(ctx, vault.ID, anthropic.BetaVaultArchiveParams{})
if err != nil {
    panic(err)
}
```

The method lives on `client.Beta.Vaults`, next to `New`, which created the vault. `vault.ID` is the ID that `client.Beta.Vaults.New` returned, and it is positional here. `Archive` returns two values, so discard the first with `_` if you only care about the error.